A team planning to break a single large application into smaller services may need an architecture decision record (ADR), a written account of the design choice. "Draft an ADR for migrating our monolith to microservices" is the prompt that the Claude plugin marketplace shows for this job. It appears under Architecture Decision on the listing for the plugin named Engineering.